Two support teams at a travel company have merged. Chloe, a systems engineer, has the IDs of the two sets of people that represented them in the company's Anthropic organization. From her Rust admin tool she needs to inspect both, edit the one that stays and get rid of the other.

These sets are RBAC (role-based access control) groups, and `client.organization().rbac_groups()` in the Anthropic Rust SDK acts on a single group at `/v1/organizations/rbac_groups/{rbac_group_id}`. Inspection uses `retrieve(RbacGroupRetrieveParams)`, a `GET` that returns `RbacGroup` when awaited. Editing uses `update(RbacGroupUpdateParams)`, which is sent as a `POST` and returns `RbacGroup` too. Removal uses `delete(RbacGroupDeleteParams)`, a `DELETE` whose result is a `DeletedRbacGroup`.

```rust
// update_params: RbacGroupUpdateParams -> RbacGroup
client.organization().rbac_groups().update(update_params).await

// delete_params: RbacGroupDeleteParams -> DeletedRbacGroup
client.organization().rbac_groups().delete(delete_params).await
```